# Identity and lifetime: why workspace keys became legacy

On Claude Platform, the lifetime of a Developer API key follows from whom it acts as. A personal key acts as the person who created it for themselves and ends when that person leaves the organization or is removed. A service account key acts as a service account and ends when the account is archived. Both are tied to an identity and cannot outlive their owner.

A workspace key has no such tie. It acts as no one, so the departure of the people who configured it changes nothing, and the key stays usable. Workspace keys are legacy, and moving an integration off one yields better security and observability.

For some workloads the remedy is to stop holding a long-lived key altogether. If the workload has an identity provider, Workload Identity Federation takes the workspace key's place, and it requires no long-lived key. Code run on a developer's own computer has a separate route, CLI sign-in.

The code that remains moves to a personal or service account key through four steps whose order matters:

1. Decide which key type fits.
2. Create the new key.
3. Deploy it wherever the old key is read.
4. Retire the workspace key.

Retirement is last because the integration depends on the old key until the new one is in place. It begins with disabling the key on the Claude Console's API keys page (`platform.claude.com/keys/api-keys`). The permanent step, deletion, waits for confirmation that requests continue to succeed.